Three different suppliers have sent Priya, who owns a bakery, agreements in the past two weeks. She asks Claude to review "the contract that came in," and she worries it will open the flour supplier's file when she meant the one from the packaging company.

Anthropic's Small Business plugin handles this in its contract-review skill, which can search Gmail for contract attachments through the Gmail connector. When several emails match the search, the skill tells Claude to present a short list of candidates, giving three details for each: subject, sender and date. It then tells Claude to ask the user to confirm which one is meant before downloading anything.

For Priya, the list would show the matching supplier emails together. She can recognize the packaging company from the sender, pick that entry, and the download waits until she has confirmed it.